The Claude for Manufacturing `onboarding` skill defines the sensitivity of commercial rates as being about "storage and audience, not secrecy from every consumer." The values can be used and displayed in internal artifacts, such as the cost-basis sheet from the `quote-build` skill and priced downtime in the morning report. They never appear in a customer-facing artifact, the readable setup summary, the config profile page, the gaps list, sample data or logs.